**Impact Alliance: who's in it?**

Three NGOs belong to it: Prosper Global, Save the Children, and CARE. The description comes from Nayid Orozco, AI Solutions and Delivery Manager at Prosper Global, in a Q&A with Anthropic about the organization's use of Claude. Orozco called the Impact Alliance "a collaborative effort across three leading NGOs to work in a more connected, efficient, and locally led way." The alliance came up when Orozco was discussing Prosper Global's interest in extending AI to local partners, and Orozco said some of that work is already taking shape across the group.